A solo practitioner who has not shared a client-update example or a retainer during setup gets this offer from Claude: "If you didn't upload a client-update exemplar or retainer, want me to write your house-style rules up as a standalone memo you can reuse?" The example documents requested beforehand are a recent update letter or email to a client, a retainer or engagement agreement that may be redacted, and, if the lawyer has issued one, a legal hold notice. These requests come from the solo house style step of `/cold-start-interview` in Anthropic's claude-for-legal litigation-legal plugin.